Midway through a setup, a DevOps engineer is asked to sign in to his error tracker a second time. He suspects that something failed, since he already approved access a few minutes ago.

Nothing failed. The sentry-autofix quickstart in anthropics/claude-quickstarts has him authorize Sentry twice because two clients hold separate credentials. The first is Sentry's Agent Plugin for Claude Code, used during the setup conversation. If Claude reports the plugin's `sentry` server as unauthenticated, he runs `/mcp` inside Claude Code and signs in. Claude Code owns that OAuth session and doesn't share it. The second is an Anthropic vault, which holds the credential for Claude Managed Agents sessions that a webhook starts. Those sessions need their own credential, and `./agents/setup.sh` obtains it by running `npm run sentry-login`.